**Annotated trace: one dependent batch, executed two ways**

An application on the Claude Messages API offers a `write_file` tool and a tool that reads a file. In one turn, Claude returns two `tool_use` blocks (requests to run a tool): `toolu_01` writes a file and `toolu_02` reads it back. The second call depends on the first. The API sets no execution order for custom tools like these, so the developer picks one.

**Run A: sequential, stopping at the first failure.** This is a valid strategy for tools with ordering dependencies.

1. `toolu_01` runs and fails.
2. `toolu_02` is never started.
3. The next user message still carries a `tool_result` for both calls. The skipped call gets this one:

```json
{
  "type": "tool_result",
  "tool_use_id": "toolu_02",
  "is_error": true,
  "content": "Not executed: the preceding write_file call failed."
}
```

**Run B: concurrent.**

1. Both calls start together.
2. `toolu_02` fails because the write has not finished.
3. Its `tool_result` has `is_error: true` and the natural error message that the read produced.
4. Claude reissues the call on the next turn.

**Where Run B is not allowed.** The computer use tool and the browser use tool remove the choice. A batch of their calls must run in the order given and stop at the first failure. The calls that did not run are returned with `is_error: true`, and each tool defines the exact text for them.

**Making this trace rarer.** One system prompt sentence reduces how often dependent calls share a turn: "Only batch tool calls that are independent of each other."